Subskill 1 (Intake & Assessment) of the Prior Authorization Review Skill, in Anthropic's Claude for Healthcare plugin, saves its result to one file:

```
waypoints/assessment.json
```

That file holds the consolidated assessment together with the recommendation. Once it is generated, the workflow reaches a human decision point: the payer professional reviews the AI recommendation and its supporting evidence before proceeding to the decision phase, which Subskill 2 handles.